**Will a scheduled deployment pause itself if its sessions can't use async tools?**

It won't. In Claude Managed Agents (beta), when a scheduled deployment has `async_tools` set to `{"type": "enabled"}` and a run's session can't use them, that run fails with `session_creation_rejected_error` while the deployment stays unpaused. If the runs keep failing this way, update the deployment to turn async tools off. In the Python SDK:

```python
client.beta.deployments.update(
    deployment.id,
    async_tools={"type": "disabled"},
)
```

Send `{"type": "disabled"}` explicitly, since a request with `null` gets a 400 error. Each session copies the value as it starts, so the change takes effect from the next run.